**Addressing finished output to the call that asked for it**

A simulation that Claude requested several messages ago has ended, and its output has to be attached to the right request. With async tools on the Claude API, the application writes a `tool_result` block, places it in the next `user` message, and may omit `status` because this is the call's final result:

```json
{ "type": "tool_result", "tool_use_id": "toolu_01", "content": "Simulation finished." }
```

The connection to the earlier call comes from reusing that call's ID as the `tool_use_id`.